**The common dev workflow for a Zoom App**

The common dev workflow in the Zoom plugin's Zoom Apps SDK Debugging Guide uses two terminals, one for the server and one for the ngrok HTTPS tunnel:

```bash
# Terminal 1: Start server
npm run dev

# Terminal 2: Start ngrok
ngrok http 3000
```

Five steps follow. The developer copies the ngrok URL, updates the Zoom Marketplace URLs if it changed, opens the Zoom client, clicks the app in the sidebar or during a meeting, and checks ngrok's local request inspector for request logs.